**If I change Claude Code policy in the admin console, when do developers get it?**

*Also, do I have to install an agent or something on each laptop? And does any plan support this?*

Policy set that way is called server-managed settings. Claude Code fetches them when it starts, then refreshes them hourly while the session runs, so a developer doesn't have to restart for a running session to fetch your change. You have no endpoint infrastructure to deploy on the laptops. The plan does matter: delivering server-managed settings through the claude.ai admin console requires Claude for Teams or Claude for Enterprise.